**Q: I know environments in Claude Managed Agents have an `archive` call. Do vaults have one as well, and does it need a params builder in Java?**

They do, and the vault ID is all you need to pass. A vault is the Managed Agents object that holds credentials for MCP servers, and the Anthropic Java SDK archives it through the `vaults()` service in the beta namespace:

```java
client.beta().vaults().archive(vault.id());
```

The shape matches the environment call you already know, `client.beta().environments().archive(environment.id())`. For a vault, the argument is the ID returned when you created it, which has the `vlt_` prefix, such as `vlt_01ABC...`.